**Decision guide: does GitHub access in Claude Managed Agents fit the project?**

GitHub access in Claude Managed Agents combines two things: repositories mounted into a session's sandbox, and a connection to the GitHub MCP server. Four questions settle whether it fits.

*Does the agent need to write back to GitHub?* With the GitHub MCP server declared, an agent can open branches, commit its changes and push them, which is the basis for pull requests.

*Where does the project run?* Three platforms offer the feature: the Claude API, Claude Platform on AWS, and Claude Models on Google Cloud (Anthropic managed).

*Is a beta feature acceptable?* GitHub access has beta status whichever model the agent uses, and requests need the beta header `managed-agents-2026-04-01`.

*What are the data handling terms?* Managed Agents is not eligible for zero data retention (ZDR). The single exception is self-hosted Managed Agents under Legacy ZDR. A session is a stateful resource, and its transcript remains until you delete it. Managed Agents is also not eligible for HIPAA, a status shared by every sub-feature, GitHub access included. These terms apply to three endpoints:

- `/v1/agents`
- `/v1/sessions`
- `/v1/environments`

An agent that works with GitHub touches all three: the agent definition declares the MCP server, the session mounts the repositories, and the environment's networking settings can determine whether the MCP server's host is allowed.